# Runbook: a Claude Tag routine's API calls are blocked

**Scenario.** An Enterprise team uses Claude Tag, Claude in Slack. A routine (work Claude does on a schedule) posts a morning digest built from an API call, and that call is now blocked. A member's task that uses personal connectors, those from the member's own account, is also declined.

**Step 1: read the routine's state.** On the channel's Configure page on claude.ai, the **Scheduled tasks** tab gives each routine's schedule, status, and last run.

**Step 2: read the channel's access.** The **Tools and access** tab lists resolved connections and any allowed domains. A member can view both lists but can't alter them there.

**Step 3: check plugins.** The **Plugins** card on that tab shows the plugins, or bundles of skills, available to Claude. Entries under **Added by members** are removable by members, and entries under **Added by your admin** are not. A member can add a missing plugin unless an admin has restricted editing to admins.

**Step 4: check two models.** Ask an admin to open **Model access** at `claude.ai/admin-settings/models`. Both models below should stay on even when no **Model** setting names them.

- *Claude Sonnet 5* runs the permission checker that reviews each pending action in channel sessions and routines. When it is off, otherwise permitted actions such as API calls are blocked, unless an auto mode allow rule (a pre-approval) names them.
- *Claude Opus 5* runs the checks on personal connector tasks, regardless of the thread's model. When it is off, Claude declines those tasks.

In this scenario both were off, which explains both symptoms. The fix is to turn them back on.